A nonprofit's volunteer coordinator uses an assistant on Claude Sonnet 5.6 and asks how long it takes to rewrite the onboarding handbook and introduce it at five branches. The estimate is far too short for volunteers, and the plan has no dates or gaps between branches.

This follows from how Claude Sonnet 5.6 estimates time. The API tells the model its approximate writing speed in a note added to the system prompt, and rough estimates draw on that speed. For a task it is given, the estimate usually assumes the model does the work. Its plans might also omit timelines and waiting periods, such as for a rollout.

The fix is in the prompt: ask for a timeline and say who will do the work.

```text
Two volunteers will do this work on weekends.
Give a timeline, including waiting periods between branches.
```